A freelance developer has built an agenda app for a town library's board meetings on Zoom. More than one copy of the app can be running, and she wants one copy to pass a message to another when the agenda changes.

The Zoom Apps SDK handles this with a pair of methods. `connect()` connects an app instance, meaning one running copy of the app, to other app instances. `postMessage()` then sends a message to the connected instances. Because messages go to connected instances, `connect()` is what sets up the link that `postMessage()` uses.

Both names belong in the capabilities list, because only APIs listed in `config()` are available:

```javascript
await zoomSdk.config({
  capabilities: ['connect', 'postMessage'],
  version: '0.16'
});
```

The zoom-apps-sdk skill in the partner-built Zoom plugin for Claude lists both methods and points to its App Communication example, `examples/app-communication.md`, for using them together.